**List Compliance Group Members and its sibling endpoints**

List Compliance Group Members, `GET /v1/compliance/groups/{group_id}/members`, returns the members of one group in the Claude Compliance API. Group IDs come from List Compliance Groups, `GET /v1/compliance/groups`, a paginated list of role-based access control (RBAC) groups and groups provisioned through SCIM (System for Cross-domain Identity Management). Get Compliance Group retrieves one group by ID. Both list endpoints accept the `limit` and `page` parameters of the organization users endpoint.

```bash
curl --fail-with-body -sS -G \
  "https://api.anthropic.com/v1/compliance/groups/rbac_group_01P9qRsTuVwXyZa2BcDeFgHjK/members" \
  -H "x-api-key: $ANTHROPIC_COMPLIANCE_ACCESS_KEY" \
  -H "anthropic-version: 2026-10-21"
```